# Workforce Identity or Google sign-in on Vertex AI in Claude Desktop

Workforce Identity on Vertex AI has to be stated explicitly in Claude Desktop configuration after October 7, 2026, 12:00 PM Pacific Time, through the credential kind `"workforce"`. An audience value alone stops implying it. A setup intended for Google sign-in drops the audience and keeps `interactive`, which from the cut-off on requires `inferenceVertexOAuthClientId`; without that ID, inference does not start. The combination that v1.40609.0 (2026-08-27) deprecated was `inferenceCredentialKind: "interactive"` together with `inferenceVertexWorkforceAudience`.